**Corporate events as a source of ideas**

A spin-off within the last 12 months is one event that can flag a company for a closer look. So can an exit from restructuring, the involvement of an activist, or a management change at an underperforming business. Lockup expirations at recent initial public offerings (IPOs) or special purpose acquisition companies (SPACs) complete the list. These five triggers make up the special situation screen that the idea-generation skill in anthropics/financial-services describes.